**My Managed Agents agent is pinned to "us". I added a session override just to raise the effort. The pin still applies since I didn't touch it, doesn't it?**

It doesn't. In Claude Managed Agents, a per-session `model` override replaces the agent's `model` object in full. An override that omits `inference_geo`, the field pinning the geography that serves model requests, clears the agent's pin for that session.

This override drops the pin:

```json
{"id": "claude-opus-5-6", "effort": "max"}
```

An `inference_geo` inside the override is applied to the session, so repeat the value to keep it:

```json
{"id": "claude-opus-5-6", "effort": "max", "inference_geo": "us"}
```

Include it when you create the session, because the pin can't change mid-session.